**Same codebase, two places it can run. How does a Zoom App tell whether it's in the main client or a meeting?**

It reads `runningContext` from the object that `zoomSdk.config()` returns. The app communication example in the Zoom plugin (Anthropic's knowledge-work-plugins repository) adds `'getRunningContext'` to the capabilities for that call and then compares the value with `'inMainClient'` or `'inMeeting'`:

```javascript
const config = await zoomSdk.config({
  capabilities: ['connect', 'postMessage', 'onConnect', 'onMessage', 'getRunningContext'],
  version: '0.16'
});

if (config.runningContext === 'inMainClient') {
  await zoomSdk.connect();
}
```

The meeting-side code branches the same way, with `config.runningContext === 'inMeeting'`.